**Questions and answers: searching research papers with Consensus and Claude**

*Which Claude marketplace plugin searches peer-reviewed science?*
Consensus does. According to its marketplace listing, it offers AI-powered search across peer-reviewed scientific research papers.

*In what form is that search supplied?*
It comes as an MCP server. The plugin named Consensus provides the Consensus MCP server, and the paper search is the purpose that the listing gives for that server.

*What kind of documents does it cover?*
The listing names one body of material: scientific research papers that are peer-reviewed. Peer review is the evaluation of a paper by other researchers in the same field before it is published.

*Where is the plugin listed?*
Its page is in the plugins area of the Claude marketplace, at https://claude.com/marketplace/plugins/consensus.

*What does a visitor click on that page to add it?*
The page has an "Add to Claude" link, which opens in a new tab.

*How does the listing word its own summary?*
The exact text is "Consensus MCP server for AI-powered search across peer-reviewed scientific research papers".